# Design note: planning around MCP tunnel limits in Claude Enterprise

Three constraints shape how an organization operates its MCP tunnels, which carry connector requests from Claude to the organization's MCP servers. Two of them are resolved by removing something, so the Owner (Owner or Primary Owner) should act together with the person who runs the tunnel stack.

**Ten tunnels per organization.** At the limit, claude.ai shows **Limit of 10 tunnels reached**. The message **This organization already has the maximum number of tunnels it may create** has the same fix: remove a tunnel that nobody uses, or ask the Anthropic account team about the limit. Removal archives the tunnel, and archiving is permanent. If someone later runs setup against the archived tunnel, it fails with a 400, and the way forward is a new tunnel.

**Two certificates per tunnel.** A tunnel holds two certificate authorities (CAs) at most. An Owner sees **Limit of 2 certificates reached**, and the setup component reports a 400 with `maximum of 2 non-archived certificates`. Revoking an unused certificate makes room. The risk lies in picking the wrong one: requests fail immediately on every install that still uses a revoked CA, and they keep failing until an Owner adds that CA again or the operator replaces it.

**Token creation depends on the API key setting.** Connect tokens and setup tokens can be created only while the organization allows new API keys. Otherwise claude.ai shows **Creating tunnel tokens is turned off for this organization**. Existing tokens work until they expire, which sets the deadline: ask the account team how to allow new API keys ahead of a connect token's expiry.

Recording which install uses which tunnel and CA makes "unused" a fact that both people can check before archiving or revoking.